**Q: In a Claude skill folder, where do helper code, docs and templates go?**

Each has its own optional directory next to the required `SKILL.md` instruction file, according to Anthropic's "Complete Guide to Building Skills for Claude":

- `scripts/` holds executable code, such as Python or Bash.
- `references/` holds documentation, which is loaded as needed.
- `assets/` holds templates, fonts and icons that are used in output.

So a Python helper belongs in `scripts/`, a long piece of documentation belongs in `references/`, and a template or font for the finished output belongs in `assets/`. None of the three directories is mandatory. A skill can include any of them or leave them all out.